A value such as `wrkspc_01SvYKoWVRVHoEbwESNvzYdR` in a Claude Compliance API List local sessions response identifies a workspace and comes from `workspace_id`. One such as `user_01GpKpLmNoPqRsTuVwXyZaBc` identifies the authenticated user and comes from `user.id`, which is always set. An unprefixed UUID like `9a1e0000-0000-0000-0000-000000000000` names the child organization and is found in `organization_uuid`. A string that starts with `clls_` is the local session's own `id`. That session identifier is unique within the parent organization, and clients should handle it as opaque because the format can change without notice.